**Inline string or uploaded file: which can I use for an outcome's rubric in Claude Managed Agents? Python, if it matters.**

Either one. The `rubric` field of a `user.define_outcome` event (Managed Agents beta) holds the Markdown criteria that the grader scores against, and it accepts two shapes:

```python
# inline Markdown
"rubric": {"type": "text", "content": RUBRIC_MD}

# a previously uploaded file
"rubric": {"type": "file", "file_id": rubric.id}
```

With `text`, the Markdown travels inside the event in `content`. With `file`, you upload the Markdown once using `client.files.upload(...)` and refer to it by its ID in `file_id`; above, `rubric` is the uploaded file. Pick the file shape when many sessions should be graded by the same criteria, since a single upload can be reused across all of them.